`BetaMcp.mcpTools(tools, mcpClient)` is the Java helper that converts Model Context Protocol (MCP) tools into Claude API tools for `client.beta().messages().toolRunner()`. It is one of four client-side MCP helpers in Anthropic's `anthropic-java-mcp` artifact, which requires Java 17 or later. `BetaMcp.mcpMessages(messages)` converts MCP prompt messages to Claude API message format. `BetaMcp.mcpResourceContents(resource)` turns an MCP resource into Claude API content, and `BetaMcp.mcpResourceFiles(resource)` prepares a resource for file upload. They are for applications that manage their own MCP client.